**Zoom App API call fails, no error message. What do I check?**

Check your OAuth scopes. In the quick reference of the zoom-apps-sdk skill, which ships in the Zoom plugin in anthropics/knowledge-work-plugins, the symptom "API call fails silently" maps to one fix: add the required scopes in the Zoom Marketplace. The entry links to `troubleshooting/common-issues.md` for diagnostics. The skill assigns other symptoms to other causes. A blank panel points to the domain allowlist, and `config()` throwing an error points to the SDK only working inside Zoom.